**Where the working code of a C# tool lives**

Looking up a value, doing the work and handing text back to Claude all happen in one lambda when using the beta tool runner of the Claude C# SDK, the helper that manages the tool loop. The lambda takes two parameters and discards the second, pulls arguments from the first one's `Input`, and returns a completed task typed as `BetaToolResultBlockParamContent`. It is assigned to the `Run` property of a `BetaRunnableTool`.

```csharp
Run = (toolUse, _) =>
{
    var location = toolUse.Input["location"].GetString();
    return Task.FromResult<BetaToolResultBlockParamContent>(
        $"Weather in {location}: 20°C, sunny"
    );
},
```